The Webex Suite MCP, presented in the Claude marketplace as Webex for Claude, has three tools for handling files:

```
webex-upload-file
webex-download-file
webex-share-file
```

Its tool list also contains `webex-manage-webhook`. The listing tells users that they can share or download files from Claude without opening Webex, as part of the integration's messaging features.